A startup founder has a script built on one of Claude's SDKs and a teammate who codes at claude.ai/code. She hopes both can use the skills that their internal server supplies, as she does in her own terminal.

Neither can during the beta. Skills over MCP, announced on November 24, 2026, lets an MCP server deliver its own skills alongside its tools. While it is in beta, it isn't available in Claude Code used through cloud platforms, claude.ai/code, or the SDKs. That excludes her script and her teammate's setup, and it would also exclude Claude Code run through a cloud platform. The beta does cover Claude Code v2.1.331 or later in the terminal and in the Desktop app's Code tab, which is why her terminal works.